Noor, a platform engineer, is cataloguing her team's AWS resources. An agent session response contains two fields that hold ARNs (Amazon Resource Names), and she has labelled one of them "role" by guesswork.

In a Claude Managed Agents session object on Amazon Bedrock, as returned by the beta endpoint `POST /anthropic/v1/sessions`, the two fields identify different things. `environment_id` is the ARN of the sandbox where the session's built-in tools run. `resource_arn` is the ARN of the session itself, not of an IAM role.

Because `resource_arn` never changes, Noor can store it as a lasting reference to the session, allowing up to 512 characters. Her catalogue must also accept an empty slot, since `resource_arn` is null for a session that was created without one.